A tooling lead wants to learn which commands Claude Code keeps being stopped from running, so that she can decide which internal destinations to trust. So far her teammates paste notices into a spreadsheet by hand, and the notices don't contain the commands.

The blocks come from auto mode, where a classifier reviews tool calls in place of routine permission prompts. To capture the exact input of denials programmatically, she adds a `PermissionDenied` hook, which receives the blocked call's input as `tool_input`.

If her hook also reads the `reason` field, it shouldn't expect the same text that appears on screen. A notice reads like `bash blocked by auto mode · /permissions · Auto mode: [Data Exfiltration]`, but `reason` carries no `Auto mode:` prefix, and it holds text such as `Blocked by classifier` instead of `No reason provided`.